**We're reviewing who can do what with one particular connector. Is there a way to see, role by role, what access it has been given?**

There is. In the beta Organization API on the Claude Platform, the List Connector RBAC Roles endpoint answers that question for a single Connector:

```
GET /v1/organizations/connectors/{connector_id}/rbac_roles
```

Replace `{connector_id}` with the ID of the Connector you are reviewing. The response lists what each of the organization's RBAC Roles grants for that one Connector, so a single call covers all the roles, but only for the Connector named in the path.